All tests passed when a weather-alert rewriter moved from Claude Opus 5.5 to Claude Fable 5.2, yet response times, spending and the wording of alerts changed. The request body differs only in the model ID.

One likely contributor is a parameter the code never set. `effort` controls how deeply the model thinks. Claude Opus 5.5 defaults to `medium` and Claude Fable 5.2 defaults to `high`, so a request without `effort` now runs one level higher. The API raises no error, and the change is visible only in cost, latency and results.

The remedy has two steps. First, set `effort` explicitly in each request so the level no longer depends on the model's default. Second, re-run the effort sweep, which compares the levels on the team's own evals, and pick the level for Claude Fable 5.2 from those results.